**`/tui`, the `tui` setting, and `autoScrollEnabled`**

`/tui` is a command that Claude Code 2.1.110 added on April 15, 2026, together with a `tui` setting. Running it with `fullscreen` switched to flicker-free rendering while staying in the same conversation. That release also added the `autoScrollEnabled` config, which could disable conversation auto-scroll in fullscreen mode.

```
/tui fullscreen
```